A course-enrollment assistant needs a second tab while the catalog stays open. Its developer's handler waits for redirects to settle, then returns only the new tab's final address.

The browser use tool (`browser_toolset_20260801`) defines a precise answer to `new_tab`, a call whose `input` is empty. The executor opens the tab, makes it active, and returns a `browser_state` block with the full tab inventory. The block also carries exactly one `tab_opened` state change, whose `tab_id` matches the entry marked `active: true`:

```json
{
  "type": "tool_result",
  "tool_use_id": "toolu_01WvHSbQVV9j5nWGvTmk4vNL",
  "toolset_name": "browser",
  "content": [
    {
      "type": "browser_state",
      "tabs": [
        { "tab_id": "tab-1", "title": "Catalog", "url": "https://example.com/catalog" },
        { "tab_id": "tab-3", "title": "", "url": "about:blank", "active": true }
      ],
      "state_changes": [{ "type": "tab_opened", "tab_id": "tab-3" }]
    }
  ]
}
```

Report the URL the tab was opened at, here `about:blank`, not one it later redirects to. Later results report the then-current URL.